The Unthread plugin for Claude, a support ticket plugin in the Claude marketplace, provides six tools. Its listing names them as follows:

```
get_current_user
list_conversations
get_conversation_by_id
get_time_series_analytics
list_custom_fields
get_custom_field
```

Four of the names begin with `get_` and two begin with `list_`. Two of the tools refer to conversations, two refer to custom fields, one refers to the current user and one refers to time series analytics.